**`stop_reason: "refusal"` and the HTTP status it comes with**

When `stop_reason` holds `refusal`, Claude declined the request. The Claude API still returns HTTP 200 for it and raises no error, so error handling never sees it. If the refusal arrives before Claude has produced any output, `content` is an empty array. Test the stop reason first and read `content` afterward, as this Python check does:

```python
if response.stop_reason == "refusal":
    print("Claude declined this request.")
else:
    print(response.content)
```